Before letting Claude invoke a tool from a script, run that tool independently and confirm it works. Once scripts are calling it, a log of all calls and results shows how the workflow proceeds, and the container IDs reveal whether reuse is happening as intended. Whether a particular call came from code is answered by its `caller` field. These checks make up the debugging tips for programmatic tool calling on the Claude API, which depends on code execution tool version `code_execution_20260120` or newer.